**Q: We're running our Claude Enterprise MCP tunnel on two Kubernetes clusters. Can I just paste the same connect token into both?**

Sharing a connect token between installs is possible, but the best practice is one token per install. An install is one deployment of the tunnel stack on a cluster or host, and a single tunnel can have several of them.

The reason is revocation. When each install has its own connect token, revoking one keeps the other installs connected. With a shared token, removing one install takes an extra step: you keep that token during the removal, then replace it on the install that remains. On Helm, each cluster holds its connect token in a Secret such as `tunnel-connect`.